**Can I simply delete the sandbox pods when taking down the old release of self-hosted Claude Managed Agents on Kubernetes? No sessions are running anymore.**

Stop the dispatcher before that. The dispatcher is the component that manages sandboxes, so the sequence scales it to zero, waits for its running pod to go away, and only then deletes the sandbox pods:

```bash
kubectl -n cma scale deployment cma-dispatcher --replicas=0
kubectl -n cma wait --for=delete pod -l anthropic.com/role=dispatcher \
  --field-selector=status.phase=Running --timeout=2m
kubectl -n cma delete pod -l anthropic.com/role=sandbox
```

Run the three commands once per environment, and change only the namespace after `-n`. Keep your servers running throughout, because sandboxes otherwise lose memory store files that they haven't saved. The servers stop in the next step.